**While our Okta setup was broken, some staff ended up with free personal Claude accounts. How do we get rid of those and stop it from recurring?**

These are called rogue free accounts. They appear when an Okta SSO/SCIM email mismatch (on an Enterprise plan or a Console organization using SCIM provisioning) keeps Claude from finding a person's provisioned seat while organization creation isn't restricted. To have them removed, contact Claude Support.

For prevention, enable "Restrict organization creation" in your organization's Identity and access settings. That setting prevents unprovisioned people from creating free accounts. With it on, a blocked person sees a clear error instead of landing on a personal account.